Whether an employee works in Claude, Claude Code, Cowork, or any other Claude Enterprise product, their prompts can be checked against the organization's policy before Claude starts generating a response. The capability that spans all of these products is inference hooks. Enterprise is the plan on which it is offered, and its status there is general availability.